**The customer token request (`role: 1`) for Zoom Cobrowse**

The customer token request in the Cobrowse get-started guide of the partner-built Zoom plugin for Claude is a POST to the developer's token service with `Content-Type: application/json`. Its body carries `role: 1`, a `userId` and a `userName`, and the page reads `token`, the JSON Web Token, from the JSON response. The URL is a placeholder.

```javascript
const response = await fetch('https://YOUR_TOKEN_SERVICE_BASE_URL', {
  method: 'POST',
  headers: { 'Content-Type': 'application/json' },
  body: JSON.stringify({
    role: 1,
    userId: 'customer_' + Date.now(),
    userName: 'Customer'
  })
});
const { token } = await response.json();
```